**Rate limited by the Claude API. How long do I wait?**

Read the `retry-after` response header, which gives the wait in seconds. In the Anthropic Python SDK, rate limiting raises `anthropic.RateLimitError`, and the exception exposes the HTTP response as `e.response`, so the headers are reachable from your handler:

```python
try:
    response = client.messages.create(...)
except anthropic.RateLimitError as e:
    retry_after = int(e.response.headers.get("retry-after", "60"))
    print(f"Rate limited. Retry after {retry_after}s.")
```

The second argument to `.get()` is a fallback: if the header is missing, the code uses `"60"`. Wrapping the result in `int()` turns it into a number of seconds that your code can work with.